An unlinked internal organization, meaning the staff-use Claude organization not yet joined to the customer-traffic organization for Enterprise Frontier Safeguards (EFS, in beta), has three restrictions. Don't use it to open the Verification Portal at https://portal.anthropic.com, don't accept terms from it, and don't request zero data retention (ZDR) for it. Any single one of these can block the link. The restrictions apply until the link is made.